The Enterprise Admin API key is created in claude.ai and authenticates a Claude Enterprise organization's calls to the Admin API. Of the core Admin API resources, three apply to such an organization: members, invites and organization info (`/v1/organizations/me`). The endpoints for workspaces, workspace members, API keys, service accounts, federation issuers and federation rules don't apply to Claude Enterprise. Other administrative APIs, such as groups and the Spend Limits API, are available to it separately.